A fitness instructor streams classes through a custom web app, and students complain that when their Wi-Fi drops the screen gives no hint of what is going on. Her contractor, Wen, needs the app to know whether the call is up, recovering or gone.

The app uses the Zoom Video SDK for Web, where the `connection-change` event reports this. The event-handling guide in the Zoom plugin, a partner-built Claude plugin, marks this event as required. Its payload carries two fields, `state` and `reason`:

```javascript
client.on('connection-change', (payload) => {
  const { state, reason } = payload;
});
```

The `state` value is one of four strings: 'Connected', 'Reconnecting', 'Closed' or 'Fail'. Wen writes a `switch (state)` with a case for each one. In the guide's example, `reason` is logged alongside the 'Reconnecting', 'Closed' and 'Fail' states.